Tray.ai is a plugin listed in the Claude marketplace on claude.com. Its listing carries the tagline "Automate 700+ apps & workflows with governance". The plugin connects Claude to a user's applications, and through that connection the user can build workflows and automate them. The listing includes an "Add to Claude" link.